**Q: We run several teams on Claude. What does the Claude Platform give an administrator or developer for building, running, and keeping track of everything?**

Anthropic's Claude Platform page describes a "command center, with analytics and controls built in," organized into four areas:

- **Build:** prototype prompts, upload skills and files, and configure agents.
- **Deploy:** run agents on hosted environments with vaults and memory.
- **Monitor:** track usage, cost, caching, and rate limits by model and by API key.
- **Manage:** control API keys, members, token limits, and security per workspace.

For oversight, the granularity differs between the last two areas. Monitoring breaks figures down by model and by API key, while the management controls apply per workspace.